Import cycles (circular imports between modules) and a boot process involving an enormous number of Python modules were two problems in Ramp's large monolithic Python codebase. Rahul Sengottuvelu, the company's CTO, assigned both to a model, asking it to fix every import cycle and to make the app lazy. He reported substantial progress on each task, with much of the code merged; he did not say either was finished. The model, as he explained to Boris Cherny in the Ramp episode of Office Hours, was Fable.